To forecast next year's Claude spend, a finance analyst multiplied the number of employees by the seat price and called it done. That spreadsheet would understate the cost, because her company is buying the usage-based Claude Enterprise plan with its single Enterprise seat.

Enterprise pricing doesn't work like Team plan pricing. The seat fee pays for access to the platform and includes no usage at all. Each token that staff use in Chat, Claude Code, or Cowork is charged separately at standard API rates, on top of the seat cost and according to what the team actually consumes.

Her forecast therefore needs two lines: one for seats and one for expected consumption. If the second line needs a ceiling, admins can set spend limits for the organization and for individual users.